**What to compare before and after a fix**

Having removed an edit from a harness built on Claude Fable 5.2, a developer needs evidence that reasoning now survives. A request pass rate is the wrong evidence. The useful comparison looks at whole conversations: which ones held on to their `thinking` blocks, and for those that did not, the turn where the break occurred. For preserved thinking, the Claude API's match between reasoning and the history before it, this measure is the per-conversation count.